**Reactive environment management with Claude Code hooks**

Someone who wants the environment in Claude Code managed reactively, for example with direnv, can build that on hooks. The March 25, 2026 release, version 2.1.83, extended the set of events available to hooks with a pair intended for this purpose. The two new hook events were named `CwdChanged` and `FileChanged`.